**How a close-month run ends**

The close-month skill is part of Anthropic's Small Business plugin, published in the GitHub repository anthropics/knowledge-work-plugins. It chains three other skills: `month-end-prep` reconciles the ledger, `cash-flow-snapshot` refreshes the 30/60/90-day forecast from the closed books, and `report-builder` publishes the close packet. The skill also specifies what the business owner should receive once that chain has finished.

First comes a recap in chat, one paragraph long. The skill tells Claude to cover revenue and margin, the gaps that are still open, the midpoint of the 30-day forecast together with its top risk, and the file paths. During reconciliation the owner triages each flagged item or explicitly skips it, and the recap accounts for that choice: anything skipped rather than resolved is listed so that the owner can come back to it.

Alongside the recap, Claude is told to render the merged close as a single HTML artifact that follows the house artifact style, referenced as `../../shared/artifact-style.md`. The skill describes this artifact as "additive to the chat recap and the packet files, never instead of them," so the owner receives all three.

The final message is short by design. Claude is instructed to say in one line that the month is closed, the forecast refreshed and the packet published. It then proposes the single most relevant next step, with at most two others nearby. Three offers is the ceiling, and an offer that the owner has already declined during the session is never repeated.